The rule on AI-generated issues in the AI Contribution Policy of the Model Context Protocol (MCP) project forbids opening issues that are AI-generated, overly verbose and not edited by a human. The project treats such issues as spam. Adding a note that AI was used does not make them acceptable, and opening them can lead to a ban from the `modelcontextprotocol` organization and its community spaces, up to and including a permanent ban.